Being able to see an MCP tunnel in the Claude Console is not enough to archive it. Viewing the tunnel list and tunnel details, without making changes, is all that the developer role allows. For this Claude Platform research preview (a request-access feature that carries traffic to private MCP servers), the rights to create and archive tunnels, rotate the token, and manage certificates go together. They come with the admin role in your organization.